A brewery's operations developer is assembling a runbook for its batch-planning agent by pasting requests from several help pages: one to archive a session, one to list events, one to change tools. Some of the pasted commands have `https://api.anthropic.com` written into them.

The agent lives on a self-hosted Claude Managed Agents server, so every one of those requests has to target `$ANTHROPIC_BASE_URL`, in a terminal that points at the brewery's own server. The reason is the credential in the request. It's either a single sign-on token or the server's API key, and a request addressed to `https://api.anthropic.com` sends that token or key to Anthropic.

Before saving the runbook, the developer searches it for that host and rewrites each URL to begin like this one:

```bash
"$ANTHROPIC_BASE_URL/v1/agents/agent_local_011CYm1BLqPXpQRk5khsSXrs/unpause"
```